**Design note: access, approval, and recovery in Claude for Google Workspace**

Claude for Google Workspace, a beta extension for Pro, Max, Ultra, Team, and Enterprise plans, edits Google Docs, Sheets, and Slides files from a sidebar. Four behaviors govern what it sees and changes.

**Reading scope.** Claude reads the relevant parts of the open file plus the current selection. Email, calendar, and other Drive files are out of view, apart from content from connectors the user turns on; other material has to be pasted or attached. One permission widens this scope. When the user or an admin grants the Sheets permission for native Google charts, Claude is able to read, change, and delete any spreadsheet that user can open, from all three apps.

**Approval modes.** A selector at the bottom of the sidebar has two settings. Under "Ask before edits," the default, Claude states its plan in plain language and holds until the user clicks "Allow." Under "Accept all edits," ordinary content edits proceed uninterrupted, while links, external images, web addresses, and anyone's access to the file still trigger a pause.

**Fixed checkpoints.** Neither mode removes the prompt for three actions: inserting an image from a web address, adding a link, and removing anyone's access. Each such prompt carries a "Security review" label, and none offers an "always allow" choice.

**Attribution and undo.** Changes land in the file itself, and Google logs them under the user's name in File, Version history, the same as edits typed by hand. Undo reverses the last change, and restoring an earlier version from version history rolls back further.